Translating a 300-page appliance manual, a localization agent on the Claude API looks up glossary terms, fetches chapters and checks earlier phrasing. It stalls at chapter nine, and the developer is puzzled because her prompt is short.

The prompt is not the only thing in the context window, the space Claude works within on a request. Tool definitions take up part of it, and so does each `tool_result` block, the output sent back after a tool call, as those blocks pile up in the history. A long-running agent with many tools or many turns can therefore exhaust its context before the task is complete. Claude Platform addresses this at four points: tool search for definitions loaded upfront, programmatic tool calling for result roundtrips, context editing for old results, and prompt caching for the cost, though not the size, of repeated definitions.